# Troubleshooting: "Where is my parsed result?" in the Claude Python SDK

**Symptom.** A developer new to structured outputs has made a request with the Anthropic Python SDK and is unsure how to get typed data out of the response.

**Background.** Structured outputs are a Claude Platform feature. The request carries a JSON schema chosen by the developer, and Claude's response conforms to that schema. In Python the shape can be written as a Pydantic model, a class derived from `BaseModel`.

**Check 1: the request includes the schema.** The call should be `client.messages.parse()`, with the Pydantic class given as `output_format`.

**Check 2: the code reads the right attribute.** After that call, the SDK places the parsed structured result in `response.parsed_output`.

```python
from pydantic import BaseModel

client = Anthropic()


class Classification(BaseModel):
    category: str
    confidence: float
    tags: list[str]
    sentiment: str


feedback_text = "Support answered fast, but the refund is still missing."
response = client.messages.parse(
    model="claude-sonnet-5-6",
    max_tokens=1024,
    output_format=Classification,
    messages=[{"role": "user", "content": f"Classify this feedback: {feedback_text}"}],
)

print(response.parsed_output)
```

**Check 3: the model supports the feature.** The code above uses `claude-sonnet-5-6`. For a project on Claude Sonnet, the other supported IDs are `claude-sonnet-5-5`, `claude-sonnet-5` and `claude-sonnet-4-6`. For a project on Claude Haiku, structured outputs work with `claude-haiku-5-5` and `claude-haiku-4-5-20251001`. Compare the `model` string in the request with these IDs character by character, including the date at the end of the Claude Haiku 4.5 ID.